# Telemetry Destinations in the Claude API

A telemetry destination is a place where the Claude API sends OpenTelemetry spans. The API represents it as a `TelemetryDestination` object, which describes four things:

- an OTLP/HTTP endpoint that receives the spans,
- the request headers that accompany every delivery to that endpoint,
- what the exported spans contain,
- which workspaces the destination covers.

Ownership sits at the organization level. Each destination belongs to an organization, and its workspace coverage determines whose spans it receives. When several enabled destinations cover the same workspace, that workspace's spans go to every one of them.

## Reading one destination

The Retrieve a Telemetry Destination endpoint returns a single destination:

```
GET /v1/organizations/telemetry_destinations/{destination_id}
```

One call reports the destination's configuration, its state, and the results of its most recent deliveries.

## The shape of the response

The example 200 response has eleven top-level fields: `id`, `type`, `display_name`, `created_at`, `updated_at`, `endpoint_url`, `header_names`, `state`, `traces`, `workspaces`, and `delivery_health`. The `type` field has the value `"telemetry_destination"`.

Two of these fields are objects with a `type` key of their own rather than plain strings. In the example, `state` is `{"type": "enabled"}` and `workspaces` is `{"type": "all"}`. Code that checks the state therefore reads `state.type`, and code that checks coverage reads `workspaces.type`. The `header_names` field is an array of strings.

```json
{
  "header_names": [
    "string"
  ],
  "state": {
    "type": "enabled"
  },
  "type": "telemetry_destination",
  "workspaces": {
    "type": "all"
  }
}
```

This excerpt shows four of the eleven fields, with a placeholder value in `header_names`.